**Whose credential the Claude Tag Vercel connector uses**

The Vercel connector for Claude Tag gives Claude a credential of its own for reaching Vercel. Claude does not connect with a person's credential. When someone in a channel where the connector is on asks about deployment status or logs, Claude reaches Vercel using its own access token, the one entered in the connector's form.